**Do I have to stitch streamed chunks together myself in the Rust SDK?**

*I assumed that streaming from the Claude API in Rust means appending every chunk to a `String` and rebuilding the message by hand. Is there really no helper for that?*

There is one, so you can drop the manual assembly. The Claude API Rust SDK provides `accumulate()`, which makes the stream build the final message in addition to delivering events. Placement matters: call it on the streaming request before `.await`.

```rust
let mut stream = client.messages().create_stream(params).accumulate().await?;
```

The order is `create_stream(params)`, then `accumulate()`, then `.await?`. You can still read events from `stream` as they arrive, and when you want the assembled result, `stream.final_message().await?` returns the complete message.